`allowNestedUserNamespaces` is a Linux option of Anthropic Sandbox Runtime (srt). It is a boolean with a default of false, and it lets the sandboxed command create user namespaces of its own. It can be set for a single command in the configuration passed to `wrapWithSandbox`. The srt README says to turn it on only where commands have to sandbox themselves that way: a browser with its namespace sandbox, rootless podman or buildah, a nested bubblewrap, or `unshare -r` in a build script. It also says to treat `denyWrite` and the mandatory denies as not holding against any command run under it.